After each lesson, a music school's Rust backend turns the teacher's rough notes into a practice plan. The school already buys its computing from AWS and would like the Claude calls to go the same way.

The Claude API Rust SDK, in beta, has clients for Amazon Bedrock behind a Cargo feature. Enable it first:

```bash
cargo add anthropic --features bedrock
```

Then build a client from the `bedrock_mantle` module. `ClientBuilder::from_env()` finds the default AWS credentials, which `Client::builder()` would not look for.

```rust
let client = anthropic::platforms::bedrock_mantle::ClientBuilder::from_env()
    .region("us-east-1")
    .build()?;
```

The choice of model decides whether this is the right module. Some models are offered on `bedrock-runtime` only, Claude Opus 5.6 among them, and those need the `bedrock` module in `anthropic::platforms` in place of `bedrock_mantle`. The crate's `src/platforms/<module>/mod.rs` shows the setup for each.